**Preview first, then confirm: which actions need approval**

Data reads, support reports and connection links go through with no preview, while anything that alters an ad account, a website or public content comes back as a preview and takes effect only once the user confirms it. This split between previewed and unpreviewed actions is how the Claude marketplace listing describes OG Ads Manager, the plugin that manages Google Ads, Meta Ads and other platforms from Claude.